**Reading an organization's invites with Anthropic's API**

A client of Anthropic's beta organization API can read invites in two ways, depending on whether it wants a list or one particular record. For a list of the organization's invites, it sends the following request, which is named List Invites.

```
GET /v1/organizations/invites
```

When the ID of an invite is already known, the client places that ID in the path to retrieve the single invite, an operation named Get Invite.

```
GET /v1/organizations/invites/{invite_id}
```